A moving company's quote assistant begins returning 400 errors that mention network access controls. The developer inspects the encryption key, finds nothing wrong with it, and drafts a ticket titled "Key looks fine, error must be bogus."

Both observations can be true. With customer-managed encryption keys (CMEK) on Claude Platform, `cmek_key_network_blocked` reports that the request to the key management service was stopped by its network access controls, such as a KMS firewall or an IP allowlist. The key itself might be perfectly healthy.

The change belongs in those network rules: allow Anthropic's published IP addresses so that its requests get through to the key management service. If the developer reviews the rules and the configuration looks correct, the next step is to contact Anthropic support.